**Q: I figured the MCP Inspector resets my server each time I run a tool, so any edit would vanish before the next call. True?**

That isn't how it behaves. The MCP Inspector, the browser-based tester built into the Python MCP SDK, maintains your server's state between tool calls. An edit made by one call persists, and later calls see it.

If your server has an `edit_document` tool and you use it to change a document, a following call to a read tool such as `read_doc_contents` can confirm the change is there. Because state carries over, you can verify the complete functionality of a Model Context Protocol server, including how it manages state, instead of only checking each tool in isolation.